**Where production traffic for self-hosted Claude Managed Agents belongs**

Production workloads for self-hosted Claude Managed Agents belong on Kubernetes, which is the path Anthropic recommends. The release includes two Helm charts for that deployment. A developer who already has agent sessions working on one laptop or server has most likely used the single-machine option, the Docker Compose stack. That stack exists for development only and should not be promoted to production as it stands.